**Waiting a full minute feels overly cautious. What actually goes wrong if I poll the Compliance API Activity Feed with `created_at.lt` set to right now?**

You lose data without noticing. In window polling, `created_at.lt` is the upper bound of the time range, and setting it too near the present misses activities that are indexed late. The drop is silent and permanent: once the lower bound, `created_at.gte`, moves past those activities, no later window can recover them. The 1-minute figure is the documented indexing lag and should not be read as a soft recommendation, so keep the upper bound at least that far back. Security posture activities need extra care, since they can take longer than 1 minute to become queryable.